# How to add and remove members of a Claude Console Workspace

Workspaces are the spaces inside a Claude Console organization where teams separate API resources by use case. Their membership is handled on the Members page at platform.claude.com/settings/members.

## Add someone

The person has to be a member of the Console organization first. Once that is done:

1. Open the Members page.
2. Click "Add to workspace."
3. Select three things: the Workspace, the organization member, and the Workspace role they should hold.
4. Click "Add to workspace" again to confirm.

Two organization roles receive Workspace permissions automatically. Every Organization Admin is added to each Workspace as Workspace Admin. Holders of the Organization Billing role can see cost, usage, and limit values for all Workspaces, and they can be upgraded to the Organization Admin role.

## Remove someone

1. Open the Members page and select the Workspace from the Workspace dropdown menu.
2. At the end of the member's row, open "More actions" (the three dots) and select "Remove member."
3. Click "Remove" to confirm.

Check the dropdown before step 2. While it shows "All," the same action removes the person from the entire organization instead of from one Workspace.

Removal from a Workspace is not possible for organization members who hold the Admin or Billing role. Those roles are granted permissions on all Workspaces automatically, and the Console does not let you take such a member out of a Workspace.